In a Java fleet-maintenance planner, every failure of the agent's multi-stage jobs is filed under the job it belongs to. Occasionally a failure arrives with no job to attach it to, and the filing code throws.

Claude Managed Agents (beta) uses `workflow_run.error` for two situations in sessions whose agent has dynamic workflows turned on: an error of a workflow run, and a start that the server refused. The event includes `error` (`Error` in C# and Go) and `workflow_run_id`, which Java calls `workflowRunId`.

When no run was created, that ID is `null`, and the Java SDK represents it as `Optional.empty()`. Python shows `None`, Ruby `nil` and Go `""`. The planner needs to test for the empty value first and record such errors against the session instead of against a run.